**Scope of `agent_with_overrides`**

`agent_with_overrides` is the form of a session's `agent` parameter that lets one Claude Managed Agents session override `model`, `system_` or `tools`. The override holds for that session only. In the Ruby SDK these three settings normally sit on the agent object, where they are set when the agent is created, and the agent still has to exist before the session begins.

```ruby
agent = client.beta.agents.create(
  name: "Coding Assistant",
  model: :"claude-opus-5-6",
  system_: "You are a helpful coding assistant."
)
```